A public library's staff assistant, running on Claude Sonnet 5, has two custom tools. One looks up a borrower's holds in about two seconds. The other asks the regional catalogue system to deduplicate records, a job of several minutes. For consistency, the developer is tempted to answer both with "started" and deliver the data afterward.

Only the deduplication deserves that treatment. Async tools on the Claude Messages API are meant for custom tools that take minutes, such as a build, a test run or a job on another system. For the catalogue job, the application replies with a `tool_result` block marked `status: "running"` and sends the outcome when it's ready.

The holds lookup should return an ordinary result. When a tool answers in seconds, that is simpler, because a result sent later usually costs one more request and a response.